**Q: Doesn't Anthropic's design-critique skill skip accessibility? I figured that after checking consistency it was done.**

It does not skip it. In the framework of the design-critique skill, part of Anthropic's Design plugin, Consistency is the fourth dimension and Accessibility is the fifth.

The Consistency check asks whether the design follows the design system, whether spacing, colors and typography are consistent, and whether similar elements behave similarly. It therefore covers behavior as well as appearance.

The Accessibility check then covers four items: color contrast ratios, touch target sizes, text readability and alternative text for images.